Shop stewards use a labor union's chatbot to find which collective bargaining agreement covers their question. To pick the right agreement, the bot stuffs long retrieved passages from many candidates into each request to Claude. The developer watches those requests swell and wants a leaner way to decide which agreement matters.

Summary indexed documents suits this goal. It is an advanced form of retrieval-augmented generation (RAG), the common method of searching a collection with an LLM. Measured against traditional RAG methods, it offers a more efficient way of ranking documents for retrieval, and it uses less context.

The developer begins by having Claude write a concise summary of every agreement in the collection. For each steward's question, Claude then ranks those summaries by relevance to the query. Sample code appears in the summary indexed documents section of the Claude Cookbook summarization recipe at https://platform.claude.com/cookbook/capabilities-summarization-guide.